Step 4 of the eval workflow in Anthropic's skill-creator skill, titled "Grade, aggregate, and launch the viewer", begins once all test runs are done. It has five parts in a fixed order. Claude first grades each run, then aggregates the results into a benchmark, then does an analyst pass over the benchmark data. After that it launches the viewer, and finally it tells the user where to review the results. The skill is published in the claude-plugins-official repository on GitHub.